An old login module at a tenant-maintenance portal redirects users, receives a code, and swaps it for a token with no hashing step. The developer reusing it for Claude accounts wonders whether the extra challenge parameters can be skipped.

They cannot. Sign in with Claude, a beta feature of Claude Platform, requires Proof Key for Code Exchange (PKCE) with `S256`. The back end creates a random code verifier and hashes it with `S256` to produce the code challenge. In Python:

```python
import secrets
from authlib.oauth2.rfc7636 import create_s256_code_challenge

code_verifier = secrets.token_urlsafe(64)
code_challenge = create_s256_code_challenge(code_verifier)
```

The two values travel at different times. The authorization request to `https://auth.claude.com/oauth/authorize` carries the hash as `code_challenge`, with `code_challenge_method=S256`. The verifier stays out of that URL. The back end stores it with the user's browser session and sends it in Step 3, the exchange of the code for an ID token.